A systems administrator at a large manufacturer has ten minutes between meetings to change a plugin for Claude in Slack. He opens the admin page and sees that the list of channels is still loading. His question is whether he must sit and wait for it to finish before making the edit.

According to the Oct 20, 2026 Claude changelog entry about Claude Tag, he can go ahead. In large organizations, plugin, skill and bundle edits on the admin pages also work while the channel list is still loading. He can make his plugin change right away, and the same holds for a skill or a bundle. The entry, labeled beta and listed for Team and Enterprise accounts, also announced that admins can set up Claude for a public Slack channel before it joins.